# MCP Types in the Claude Platform Beta Messages API

The beta Messages API on the Claude Platform defines a group of types for tools that come from MCP servers. They cover three stages: how a tool is described, how it is configured, and what it returns.

**Description.** `BetaMCPTool` represents a tool the way an MCP server lists it. It has a string `name`, which is the tool's name on that server, an `input_schema` of type `map[unknown]`, and a `description` string that is optional. `BetaMCPToolParam` is documented with the same description as `BetaMCPTool`.

**Configuration.** Tools from a server are configured within an MCP toolset, and two objects do this work. `BetaMCPToolDefaultConfig` holds the default configuration for tools in the toolset, and `BetaMCPToolConfig` holds the configuration for one specific tool. Each object has the same pair of optional booleans, `defer_loading` and `enabled`.

**Results.** The content of an MCP tool result is typed as `BetaMCPToolResultContent`, a union with two members. One is `BetaTextBlock`. The other is `BetaMCPToolResultImageBlock`, an image that the MCP tool returned. When an image is left out, a `text` block stands in its place.

**Sending results back.** The param counterpart is `BetaMCPToolResultContentParam`, which is either a `BetaTextBlockParam` or a `BetaMCPToolResultImageBlockParam`. The image variant is an image from an MCP tool's result that is being sent back from an earlier response. Its `type` is `"image"`, and its `source` is a `BetaBase64ImageSource` carrying the media type and base64 data. It also accepts `transformations`, an optional and nullable `BetaImageTransformationsParam` that configures the transformations the server applies to the image before the model observes it.